Access Transparency turns human access by Anthropic employees into audit events that a customer organization reads through the Compliance API. The records concern covered content, meaning prompt and response content sent through the Claude Messages API or Claude Code sessions, subject to exclusions. The feature is offered only to eligible customers. An organization learns whether it qualifies by reading its contract terms or by contacting its Anthropic account representative.